The Developer Console's output comparison mode put the outputs from different prompts side by side so that a developer could compare them. It was new on July 9, 2024. Anthropic released it on the same date as another Developer Console ability, the automatic generation of test cases for prompts using Claude.